**Where effort is set in Code**

Users of third-party (3P) Claude Desktop deployments who updated to v2.110.0 found effort as a separate control sitting next to the model's name in the Code tab. The layout was reported in the release of 2026-09-15, among the changes for those deployments. It came from moving the Code tab over to the standard model picker.